Data theft, malicious code execution and sabotage are three possible outcomes when the stack that connects AI agents to their resources is compromised. The stack in question is built on the Model Context Protocol (MCP), which gives agents a standardized way to connect to external services, file systems, databases and APIs. Anthropic issues this warning under the heading of tool access in its guide "Zero Trust for AI Agents."